**Drawing our architecture diagram: who handles prompts and outputs on Claude Platform on AWS, and whose infrastructure do they sit on?**

Anthropic handles them. On Claude Platform on AWS, Anthropic processes and stores your content, such as prompts and outputs, on AWS infrastructure.

One exception depends on workspace age. For workspaces created before September 18, 2026, 00:00 UTC, Anthropic might process and store that content outside AWS, so check each workspace's creation date before labeling the diagram. For details on how content and metadata are processed and stored, read Anthropic's data use policies at https://www.anthropic.com/legal.